**Normal, fixable or needs redesign? Sorting observations from a Claude async tool program**

A developer runs Anthropic's Python tutorial loop (Claude Messages API, `claude-opus-5-6`), which executes the slow tool `run_tests` in the background, and then begins adapting it.

| Observation | Verdict | Reason or action |
| --- | --- | --- |
| Nothing prints for a while before the report | Normal | The stand-in `run_tests` sleeps for 10 seconds. |
| Claude calls `wait` in one run and ends its turn in another | Normal | `claude-opus-5-6` can wait either way after calling `run_tests`, and the loop supports both. |
| The report of the failed test reads differently each time | Normal | The program prints Claude's `text` blocks, whose wording varies. |
| `Claude stopped early: max_tokens` | Fixable | Increase `max_tokens` in the loop and run again. |
| Exit with a 400 error | Fixable | Find the message in the list of async tool errors. |
| The real suite takes 45 minutes | Fixable | Raise the limit that applies after Claude ends its turn above the slowest tool's duration. |
| Real test logs include third-party text | Needs redesign | Treat output that can carry outside text as untrusted. |
| A new tool deploys code or sends a payment | Needs redesign | Apply the guidance on handling async tool output safely. |

The 45-minute row involves two constants:

```python
MAX_WAIT_SECONDS = 600
MAX_IDLE_SECONDS = 1800
```

The first limits a single wait. The second limits how long the loop waits for a running call once Claude has ended its turn, and the loop ends if none finishes in that time. Each value is the program's own choice. At 1800 seconds, which is 30 minutes, the loop could give up on a 45-minute suite before it finishes.